A back-end engineer at a language school already has a server that receives students' typed questions. Each question arrives as text and then goes nowhere, because nothing on the server passes it to an AI model yet. The school wants Claude to answer through AWS Bedrock (Amazon Bedrock).

The missing piece is the Bedrock client, the component that a server uses to make requests to AWS Bedrock. It sits on the application's own server, between the incoming chat message and AWS Bedrock. When a student's question comes in, the server uses the Bedrock client to send a request containing the user message (the student's text) and a model ID, which names the model that should answer, such as Claude Haiku or Claude Sonnet. The chosen model then processes the request and generates the reply.